**Q: I need to adjust permissions and client authentication on an Active Claude Linked billing app. Will that pause new customer sign-ups?**

Neither edit starts a review, so neither limits who can link. On a live Linked billing app (Claude Platform OAuth, beta), four things go to Anthropic for review when changed: the name, the logo, the homepage, and the redirect URIs. Changing any of them restricts new connections to test users until Anthropic approves, and the restriction stays in place if Anthropic rejects the change. Organizations with invoiced billing, where Anthropic invoices you for API usage, are the exception: Anthropic reviews neither the app at publish time nor any later change to it.